Being asked to approve again each time you use your Claude account to enter another app is expected behavior, not a fault. Nothing reaches the app until you review its request, which may include an app-specific ID with the time and method of your last Claude login, your email address and its verification status, and your full name. An app may also ask to keep access without another sign-in, letting it look up your current name and email until you unlink it or the access expires. All of this appears on the approval page of Sign in with Claude, which is in beta.